**What exactly counts against a Managed Agents session budget? Just tokens?**

Tokens are one of three components. In Claude Managed Agents (beta), the budget is compared with the session's list cost, a running dollar total priced at public list rates. It adds up:

- Model tokens, charged at the list price of each model that served them.
- Web searches, at $10 USD per 1,000 searches.
- The session's running time, at $0.08 USD per hour.

An agent that searches heavily or runs for a long time therefore moves toward its cap through those charges as well as through its model usage.